Connectors on the Claude Team plan link Claude to workplace tools: Google Drive, Gmail, Google Calendar, GitHub, Microsoft 365 and Slack. Once connected, Claude can search and retrieve context from existing documents, emails, calendars and team communications. No manual uploads are needed for that material. Connectors are included with Standard seats, and Premium seats have them too.